Flattening a tool loop means pre-fetching its inputs so that the task fits in a single Claude API batch request. In the worked example in Anthropic's cookbook, the flattened version ran at roughly half the cost of the interactive configuration. It is an architecture decision and not a parameter to flip: it changes how the model reasons, and the flattened run held its pass rate less firmly.